**Q: Can I freeze the set of tools an MCP server gives Claude, so the server isn't queried for its list before sampling?**

Yes, by pinning the listing. An `mcp_toolset` in the Claude beta Messages API takes an optional `tools` array. If you supply it, the MCP server is not asked for its tools before the model samples, and the toolset consists of precisely the entries you provided. Your `default_config` (settings for all tools) and `configs` (overrides by tool name) are still applied on top of those entries.

You don't need to write the array yourself. Take it from the `mcp_tool_listing` block that an earlier response returned, which records the tools the server listed at that time, and place those entries in the toolset's `tools` field.